**Does the Compliance API store a copy of exported files? I want to confirm that a file we hold is the one that was sent.**

The file itself is never recorded in the activity, but you can match it by hash. A `claude_file_exported` activity from `GET /v1/compliance/activities` can carry `file_sha256`, the SHA-256 digest of the exported file's bytes, written in lowercase hex. It exists so that an auditor can match the event to a copy of the file: compute the SHA-256 digest of your copy and compare the two values. The digest is set when `export_destination` is "connector" (the file went to an MCP server), unless the organization has a customer-managed key, in which case it isn't set.